An e-commerce developer asks an agent to migrate a large codebase off an old payment helper. The work has two searches: finding every template file across nested folders, and finding every place where the helper's name appears. He wonders whether he must build an index for the agent first.

Claude Managed Agents includes two search tools in the prebuilt `agent_toolset_20260401`, one for each question. The `glob` tool does fast file pattern matching using glob patterns, so it locates the template files by their names and paths. The `grep` tool performs text search using regex patterns, so it finds the helper's name in the code.

Both belong to the toolset's eight built-in tools and are active when the toolset is enabled. He can also set each individually in `configs` with `enabled: true` or `enabled: false`.